**`claude rm --force-remove-worktree`**

```bash
claude rm <id> --force-remove-worktree <worktree-id>
```

This Claude Code command repeats a background session delete that was refused because git or a `WorktreeRemove` hook couldn't remove the worktree, and it removes the directory anyway. Claude Code v2.1.268 introduced the behavior, along with the equivalent second delete in agent view (`claude agents`, research preview). In that release it covered only a linked worktree under the repository's `.claude/worktrees/` that had no uncommitted changes to tracked files, no nested repository inside it, and no other session's record naming it. Previously, a repeated delete met the same refusal.